**How can I see which of our own buckets are registered with our Claude API organization, and in what order does the list come back?**

The Claude API calls a bucket registered from the organization's own cloud account External Storage, and two of the beta Organization endpoints read it:

```
GET /v1/organizations/external_storage
GET /v1/organizations/external_storage/{external_storage_id}
```

List External Storage, the first route, returns the organization's External Storage with the newest first. Get External Storage, the second route, takes an ID in the path and returns that one External Storage in the organization. Use the list for the overview and the get call when you already know the ID.